**An edit to `thinking` that reaches only one of two roles**

Consider a Claude API request in which a developer adjusts this field, expecting it to affect everything involved in the response:

```json
{"thinking": {"type": "adaptive", "display": "summarized"}}
```

If the advisor tool is listed in `tools`, the effect is narrower than that. The setting governs the executor and doesn't extend to the advisor.